**Why does saving `claude ultrareview` results to a JSON file fail with "Workspace not trusted" on my laptop?**

The redirect stops Claude Code from asking about trust. In a folder you haven't trusted, the `claude ultrareview` subcommand has to ask whether you trust it, and it can't when standard input or standard output isn't a terminal. This command sends standard output to a file:

```bash
claude ultrareview --json > findings.json
```

In an untrusted folder, it exits with code 1 and `Error: Workspace not trusted` before any review starts.

On your own machine, run `claude` in that folder, accept the workspace trust dialog, and then rerun the same command. This doesn't work in your home directory, where trust is never saved, so use a project directory.